A message thread is a beta feature of the Claude Messages API that holds a conversation on Anthropic's server for a short period. The full conversation, the system prompt and the tool definitions go up once, on the first request. Every later turn carries only the new messages and the `id` of the previous response. Before calling the model, the API reconstructs the whole conversation from what it stored, so the application does not resend the earlier history.